**Can I configure all of the Anthropic SDK's OpenTelemetry settings from environment variables? I assumed every option had one.**

Four of them do, and two don't. The options control what a span contains and where spans go. All can be set in code, and these also have an environment variable (Python option names shown):

- `traces.content_mode`: `ANTHROPIC_OPEN_TELEMETRY_TRACES_CONTENT_MODE`
- `traces.max_content_bytes`: `ANTHROPIC_OPEN_TELEMETRY_TRACES_MAX_CONTENT_BYTES`
- `propagation` (every SDK except C#): `ANTHROPIC_OPEN_TELEMETRY_PROPAGATION`
- `open_telemetry`, to turn spans off: `ANTHROPIC_OPEN_TELEMETRY`

The other two are set in code: `conversation_id`, which links several calls into one conversation, and `tracer_provider`, which picks the OpenTelemetry tracer provider that receives the SDK's spans.